**Q: I'm on Pro and planning to make a bunch of dashboards and a couple of those short videos this week. I assumed Claude Data has its own allowance, separate from my chats. Is that right?**

That assumption is wrong. Claude Data counts toward your plan's usage limits, the same way the rest of your work with Claude does. Building dashboards, data stories, short videos or written summaries in Claude Data draws on the usage limits of your Pro plan, which also cover your ordinary chats.

This isn't particular to Pro. Claude Data is available on Pro, Max, Ultra, Team and Enterprise plans, and what you do in it is counted against the usage limits of the plan you have.